An alerting job at a parcel-locker operator ignores every security control that has neither passed nor failed. The developer then realizes that a setting nobody could read is being skipped just as silently as an irrelevant one.

The job filters the Compliance API's Security posture results on `rating`, and three different statuses share the rating `descriptive`. `not_evaluated` means a setting could not be read: either the control's own setting or another that decides whether the control applies. `not_applicable` means the control does not apply to this organization. `descriptive` belongs to an information-only control, which is reported without being rated; any attestation (a person's recorded verdict) on such a control is never shown.

Branching on `status` separates them. The job can raise a notice for `not_evaluated` and leave the other two alone. The `attestation` field is `null` for all three.